**Am I right that freedom-to-operate opinions and claim charts aren't done through the Patlytics connector in Claude?**

Yes. Deeper work of that kind runs in the Patlytics web app. This includes freedom-to-operate opinions, claim charts for infringement and invalidity, and patent drafting. The Patlytics connector itself offers five read-only tools for searching patents and non-patent literature, looking up patents, and listing saved patents. Every result from the connector links to the Patlytics web app, so you can move from a search result in Claude to the web app when you need one of those deeper tasks.